**A sample token response**

The token response is the JSON that `https://auth.claude.com/v1/oauth/token` returns after a successful code exchange in Sign in with Claude (beta). For the scopes `openid email`, an example looks like this:

```json
{
  "access_token": "EXAMPLE_ACCESS_TOKEN",
  "token_type": "Bearer",
  "expires_in": 3600,
  "id_token": "EXAMPLE_ID_TOKEN",
  "scope": "openid email"
}
```

Sign-in relies on `id_token`, the signed JWT with claims about the user, and only after the app has validated it. The `access_token` field is present, but signing the user in doesn't require it.